**Q: Hi, beginner here! Every question in my app gets sent to Claude along with the same huge product manual. It's slow and pricey. Is there a feature for this?**

Prompt caching is the one you want. It lets the Claude API resume from a prompt prefix it has already cached, so that opening portion isn't processed again, which lowers both processing time and cost. A manual repeated on every call counts as a large amount of context or background information, one of the cases where caching is especially useful. The others are prompts with many examples, repetitive tasks with consistent instructions, and long multi-turn conversations. In the Messages API you opt in with the `cache_control` field.